**Q: Our repository's Code Review setting is Manual, which suits most work, but I have one high-priority PR where I'd like Claude to look at every push. Can I do that without changing the whole repo?**

Yes. Post this as a top-level comment on that GitHub pull request:

```text
@claude review always
```

Code Review starts a review and subscribes the pull request to push-triggered reviews going forward, so your subsequent pushes start reviews. On a draft, the subscription takes effect once you mark the pull request ready. On a pull request from a fork, you still need to comment `@claude review` for each review. A push that leaves the pull request adding and removing the same lines can keep the earlier result. To end the subscription, comment `@claude review stop`.